Kenji works on a very large codebase and wants Claude Code, running through Amazon Bedrock, to hold as much of it in one session as possible. Out of habit he has been tacking `[1m]` onto every model ID, unsure which ones need it.

The context window is the number of tokens a session can hold, and several models already run with the 1M token window by default on Amazon Bedrock. The Fable models, Sonnet 5 and later, and Opus 4.7 and later get it with no suffix, on both the Invoke API and the Mantle endpoint (Bedrock's endpoint that uses the native Anthropic API shape). Haiku 5.5 also runs with 1M by default on the Invoke API.

Kenji should check his Claude Code version: before v2.1.287, Fable models and Opus 4.7 and later defaulted to 200K on the Invoke API.